After a configuration change, an agent on the Claude API shows this pattern: each call is briefer, fewer tokens are spent, tokens stream at about the old pace, and the count of calls per task has shifted. Some capability has been traded away too, which an eval of the application's test tasks can check. That combination is what lowering effort produces. It shortens calls by cutting tokens rather than raising output speed, and in loops it usually alters how many calls occur.